Kofi is writing the viewer that displays a charting widget from an MCP Apps server in his analytics tool. He can't tell where the widget's security policy and permissions arrive, one item looks like gibberish, and a metadata key the server sent is gone.

His data comes from `readMcpResource()` in the TypeScript Agent SDK (v0.3.280 or later, when the init message's `capabilities` include `mcp_read_resource_v1`). Every entry in the returned `contents` array is one content item from the server. An MCP Apps server places the resource's `ui.csp` and `ui.permissions` in the entry's `_meta` field, so he reads them there. A binary item carries base64 data in `blob`. Any `_meta` key under the `com.anthropic/` prefix is removed, because that prefix is reserved for Claude Code. Kofi still renders everything in a sandbox, since the contents are untrusted third-party HTML.